`/add-commerce-flow` performs three actions each time it adds a flow to an existing agent. It copies the skill for that flow, it wires the tools that the skill calls, and it writes the flow's first eval cases. The command handles one flow, and it comes from the Claude Code plugin that ships with Claude for commerce, an open-source blueprint for building shopping and merchant agents on Claude.